`geometry_inputs` is a line-item field on the claude-for-manufacturing intake form that lists every file or statement from which the part's shape could be read. Each entry has a `name`, a `type`, a `revision` (string or null) and a `source_ref`. The permitted types are `drawing_pdf`, `drawing_image`, `drawing_text`, `step`, `other_3d`, `text_spec` and `prior_part_ref`. The field is required, yet the list may be empty, and an empty list says that the package carries no geometry at all.